The Claude API skill automates cost optimization inside Claude Code through two commands. Run `cost-optimize` first; it profiles where tokens go and applies the cost levers in order, beginning with caching.

```text
/claude-api cost-optimize
```

Afterward, run `hillclimb` in the directory that holds your evaluation, where it searches for a cheaper configuration.

```text
/claude-api hillclimb
```